**Four mistaken beliefs about Enterprise Frontier Safeguards access**

Each claim below sounds plausible and is wrong for Enterprise Frontier Safeguards (EFS), which is in beta, on Claude Platform on AWS.

**"A BAA and HIPAA readiness have the same effect on eligibility."** They differ. Holding a Business Associate Agreement (BAA) with Anthropic doesn't, taken alone, stop you from using EFS on Claude Platform on AWS. HIPAA readiness is a setting turned on for an organization, and an organization where it's on can't get EFS.

**"If the Compliance API turns out to be unwanted, an admin can disable it."** Accepting the EFS terms turns on the Compliance API, which records activity. In a Claude Console organization that has EFS, turning it off is not something you can do yourself.

**"The Compliance API will climb to our parent organization."** It won't travel that way. When a Claude Console organization sits under a parent organization, the Compliance API doesn't spread to the parent or to the other organizations beneath it.

**"Access Transparency covers the whole organization at once and can be rolled back."** Access Transparency, which records Anthropic personnel access to the data it covers, turns on workspace by workspace and stays on permanently. On Claude Platform on AWS, two actions start it for a workspace: turning on EFS and attaching a customer-managed key. On Claude Platform and on Claude Models on Google Cloud (Anthropic managed), a third action does as well, namely turning off Anthropic Human Review for that workspace. Companies that offer EFS to their customers have different Access Transparency rules, which hold only in the organization carrying the customers' traffic.